**Q: How do I get Claude Code running in my project, and how much time is it meant to save on debugging?**

Anthropic's October 2025 article "Fix software bugs faster with Claude" gives two commands for Claude Code, its command line tool for agentic coding. Install it with npm:

```
npm install -g @anthropic-ai/claude-code
```

Then launch it in your project:

```
claude
```

From there, you describe the issue, and the article says Claude Code analyzes the entire codebase, examines dependencies and gives specific reasons for the failure, such as a failing checkout. On time savings, Anthropic's claim in the article is that typical debugging time drops from hours to minutes.